**Q: Am I right that Anthropic's Code Modernization plugin for Claude Code isn't tied to one language, and that it handles more than simple version upgrades?**

Yes, according to its README. Anthropic says there that the plugin works with any language and any kind of move, and it names three kinds:

- A newer version of the same technology, such as Java 8 to 17 or .NET Framework to .NET 8. The `modernize-uplift` command handles this.
- A rewrite in another technology, which is the job of `modernize-transform`.
- A rebuild on a new architecture, done with `modernize-reimagine`.

A version upgrade is therefore one of three supported routes, and the plan that the plugin produces recommends which one to take.